Yuki configured Claude Code login rules for her media company from claude.ai, expecting new hires to be pointed to the right account. On a fresh laptop, a new editor-tools developer runs `claude` and none of the rules shape his first login.

The rules were in server-managed settings, which a developer receives only after authenticating into the organization. Those settings can't redirect a first login. Yuki should deploy `forceLoginMethod` (which login method to use) and `forceLoginOrgUUID` (which organization is allowed) as managed settings through her device management tooling.

She shouldn't delete the claude.ai copy yet. An organization that also distributes server-managed settings from claude.ai sets both keys there too, until every client runs Claude Code v2.1.299 or later.